**Questions and Answers on "The path to an AI-native SDLC: where and how to start"**

*Who wrote it, and when?*
Louis Claxton, Reshmi Krishna and Bernard Park wrote the article, which Anthropic published on Claude.com on December 17, 2026. SDLC stands for software development lifecycle.

*What does it cover?*
It sets out prerequisites and three steps. An organization agrees on targets, finds its biggest bottleneck, and fixes that bottleneck with one team.

*Why isn't faster coding enough?*
According to the authors, AI-assisted coding gets more work moving, but the work backs up at code review and release evidence.

*Does everything have to change at once?*
The authors say it doesn't. They recommend locating the stage where work waits the longest, fixing it with a single team, and then turning to the next stage.

*When is an organization ready for Step 1?*
It is ready when six things are true for at least one team. The team uses Claude Code on real work every week. Agents can read and check the codebase and ticket systems. Claude Code telemetry goes to a system that is already monitored. Limits exist on what agents can reach. The technical setup is in place for success. Finally, a directly responsible individual (DRI) or a specific team owns the rollout, with a senior leader as champion.

*What happens in Step 1?*
Engineering, security, product and release agree on shared overall targets, since teams without them can work at cross purposes. The article advises choosing one number for speed and one for quality. The first identifies the bottleneck, and the second guards against speed that comes from reducing the integrity of the final output.